**Translation A and `"01xundefined"`**

Translation A, the rulebook-guided TypeScript port in the run1-toml run of Anthropic's code-migration-kit-with-claude-code, was meant to reproduce the behavior of toml 0.10.2's `_dump_str` exactly. For a leading control character it did not:

```
Python:         _dump_str('\x01')  →  IndexError
Translation A:  _dump_str('\x01')  →  "01xundefined"
```

The difference report noted that A neither corrupted the string identically nor crashed. Row 2 was ruled "both wrong", since the scratch baseline, Translation B, also departed from the parity baseline, intentionally in its case.